**Two attribute paths to the same preview key**

The ID that ties a Claude Managed Agents (beta) preview together sits in different places: nested as `event.event.id` on the `event_start` announcement and at the top level as `event.event_id` on each `event_delta` fragment. Python code uses the right path as its dictionary key, checks for `None` before saving, and rebuilds the visible text with a join over `preview.content`. The snapshots being saved come from `accumulate_managed_agents_event`, given `None` at the start and the stored entry afterward.

```python
if event.type == "event_start":
    snapshot = accumulate_managed_agents_event(None, event)
    if snapshot is not None:
        previews[event.event.id] = snapshot
elif event.type == "event_delta":
    preview = accumulate_managed_agents_event(previews.get(event.event_id), event)
    if preview is not None:
        previews[event.event_id] = preview
        print("".join(block.text for block in preview.content))
```